**Execution trace: one call to `ConversationManager.send` in Python**

This trace follows a small multi-turn wrapper for the Claude API, written with the Anthropic Python SDK. Its constructor takes a client, a model and a system prompt, saves them as `self.client`, `self.model` and `self.system`, and sets `self.messages = []`. The method being traced is:

```python
def send(self, user_message: str, **kwargs) -> str:
    self.messages.append({"role": "user", "content": user_message})
    response = self.client.messages.create(
        model=self.model,
        max_tokens=kwargs.get("max_tokens", 16000),
        system=self.system,
        messages=self.messages,
        **kwargs
    )
    assistant_message = next(
        (b.text for b in response.content if b.type == "text"), ""
    )
    self.messages.append({"role": "assistant", "content": assistant_message})
    return assistant_message
```

Assume the object was built with `model="claude-opus-5-6"` and `system="You are a helpful assistant."`, and the caller runs `send("My name is Alice.", output_config={"effort": "high"})`.

1. The history goes from zero entries to one, a `user` message.
2. The request is assembled. Model and system prompt come from the constructor's values. The caller named no output limit, so `max_tokens` is 16000. The extra `output_config` keyword passes through `**kwargs` to `messages.create`.
3. The response's content blocks are scanned in order. The first block whose type is `text` supplies the reply, and other blocks are not stored. Had no text block been present, the result would be `""`.
4. The reply is appended with the `assistant` role, bringing the history to two entries.

A second call, `send("What's my name?")`, repeats these steps with the same model and system prompt. It sends three messages and finishes with four stored. The first exchange is among those sent, which is what lets Claude Opus 5.6 answer with the name Alice.